# Timeline: integrations and settings across two Claude Code releases

## 2.1.259

Organizations gained `managedMcpServers`, a managed setting that gives every user a set of HTTP/SSE MCP (Model Context Protocol) servers. Its entries are shaped like those in `.mcp.json`, and any entry naming a command to run is skipped.

GitLab support grew. Claude Code began recognizing `glab mr create/merge/close/reopen/note/update`, so merge requests appear as `MR !N` in the collapsed tool summary and refresh the footer MR badge. Run inside a GitLab repository, `/install-github-app` started explaining that it is GitHub-only and pointing to the GitLab CI/CD docs.

## 2.1.260

The Claude apps gateway received `oidc.scope_on_refresh`, meant for identity providers that return an id_token on refresh only when asked for `openid` again. On Amazon Bedrock, the gateway stopped using a one-token request to count input tokens for an aborted request and switched to AWS's free CountTokens API, which needs the `bedrock:CountTokens` grant.

Server-managed settings changed so that `claudeMd`, a managed CLAUDE.md, stopped triggering the security approval dialog. Hooks, shell-command, sandbox and unsafe `env` settings continued to require approval.

Settings errors became more informative. Permission rules like `Bash(ls) x`, which carry text after the closing parenthesis, had never matched anything; they were now reported as invalid settings instead of being silently ignored. For rules such as `Edit(C:\dir\(name)\**)`, where `\(` is read as an escaped parenthesis rather than a path separator, the error began suggesting an unambiguous spelling.